**`workspace:developer` and `workspace:inference` rules**

Two values of a federation rule's `oauth_scope` mark the rules that an OAuth token can manage: `workspace:developer` and `workspace:inference`. A workload identity federation rule set to some other scope may have to be handled from a Console session. An administrator should check this value before using an `org:admin` OAuth token to disable a rule for a workspace through the Claude API's beta Remove Federation Rule Workspace endpoint.